**Will the Claude Console ask about my end users when I enable EFS?**

*A colleague mentioned a question about end users during Enterprise Frontier Safeguards setup. When does it show up, and does it matter if I never see it?*

The Claude Console might ask it when you create a workspace with Enterprise Frontier Safeguards (EFS) on, or when you turn on EFS for the workspace. On Claude Platform's whole-application path, it matters if your application has no approved user profile yet. If the Console asked, answering **No** with EFS selected creates or selects the profile, and you wait for Anthropic's approval. If it didn't ask, or you enabled EFS through the Admin API, you create an `application` user profile and request EFS approval for it.